**How to build a read-only catalog screen on Claude Models on Google Cloud (Anthropic managed)**

Suppose an internal tool must show developers which models, files, skills, and message batches exist, and must change nothing. Access comes from Google Cloud IAM permissions that belong to the `claude.googleapis.com` service, and each API route requires one of them.

1. **Write down the calls.** Each collection route has its own `list` permission, and the detail view for one model uses a `get` permission:

```
GET /v1/models              models.list
GET /v1/models/{model_id}   models.get
GET /v1/files               files.list
GET /v1/skills              skills.list
GET /v1/messages/batches    messageBatches.list
```

2. **Pick the smallest predefined role.** All five permissions are held by Claude Admin, Claude User, and Claude Viewer. `roles/claude.viewer` (Claude Viewer) is enough, because it bundles every `get` and `list` permission on workspace resources.

3. **Grant the role on the Google Cloud project.** The project is where `roles/claude.viewer`, `roles/claude.user`, and `roles/claude.admin` are granted. The permissions inside a role are checked on a workspace or on the Anthropic organization.

4. **Know what else the grant includes.** The catalog only needs lists and model details, yet the Viewer role reaches actual data as well. It can download files and read the results of message batches.

5. **Know where the grant stops.** A "try this model" button won't work under this role, since Viewer can neither send messages nor count tokens.

6. **Handle the refusal.** When the caller lacks the permission for a route, Google Cloud answers with HTTP 403. Have the tool print the route beside the error, so that the missing permission is easy to look up in the list above.